**Q: We're launching a brand in several markets that don't use English, some with other alphabets. Does the claude-for-legal clearance skill look beyond English sound-alikes?**

It is written to. According to Anthropic's `/ip-legal:clearance` skill, when non-English-speaking jurisdictions are in scope, an English-only phonetic sweep misses the most common source of cross-border conflicts. The skill adds three checks: translation equivalents, meaning the mark translated into the relevant languages; transliteration, meaning the mark written in the relevant script (Cyrillic, Chinese/Japanese/Korean, Arabic, Hangul, Thai); and script variations, meaning marks registered in a non-Latin script that sound like yours when romanized.

If Claude can't do that analysis, it is told to say: "Cross-language phonetic and translation-equivalent analysis not performed — this is the most common source of cross-border conflicts. A clearance search in [jurisdiction] should include it."